A support operations analyst wants a script that first pulls the articles already in a knowledge base used with Zoom Virtual Agent and then adds a new one about a shipping policy. The Knowledge Management part of the Zoom Virtual Agent API handles both on the same path, as listed in the Zoom plugin's Virtual Agent reference. The HTTP method decides which action happens:

```
GET  /km/kbs/{kbId}/articles   # Get articles, operation ID GetArticles
POST /km/kbs/{kbId}/articles   # Create article, operation ID CreateArticle
```

Both paths sit under the base URL `https://api.zoom.us/v2`, with `{kbId}` replaced by the ID of the knowledge base. The analyst calls `GetArticles` to see what exists and `CreateArticle` to add the new entry. Scopes are defined per operation, so the API Hub page for each of the two should be checked first.